A designer joined a software agency three weeks ago. A colleague ran a client call before he arrived, recorded it with tl;dv, the AI notetaker and meeting recorder, and shared it with the team. He wonders whether Claude can look at that call, given that he never attended it, or whether Claude would see only his own meetings.

The tl;dv connector for Claude covers both cases. It reaches the user's own calls and the calls shared across the user's team and company, so the colleague's shared recording is within range. What the connector grants is read access to material that tl;dv has already captured: meeting transcripts, AI notes, summaries and highlights. The recording is done by tl;dv on Google Meet, Zoom or Microsoft Teams, and Claude reads the result. The designer can therefore ask Claude for the notes or the transcript of that earlier client call.